# Configuration review: model names proposed for a Claude for Outlook rollout

An IT team submitted these names for Claude for Outlook, which supports Claude Opus 4.7 or later and Claude Sonnet 5 or later. Most staff connect through an LLM gateway with `gateway_api_format: anthropic`, and one group connects to Microsoft Foundry directly (Foundry direct).

```text
gateway alias        prod-default           routes to Claude Opus 4.8
gateway alias        prod-claude-opus-4.8   routes to Claude Opus 4.8
gateway alias        claude-sonnet-5-eu     routes to Claude Sonnet 5
Foundry deployment   claude-sonnet-5-eu     Claude Sonnet 5
```

**`prod-default`: change it.** Outlook works out the model family and version from the ID, and this alias carries neither. An alias must include the whole Anthropic model ID of the supported model that it routes to.

**`prod-claude-opus-4.8`: change it.** The version has to be written with hyphens. `prod-claude-opus-4-8` fixes this line and the one above.

**`claude-sonnet-5-eu` on the gateway: approved, with a condition.** The alias contains `claude-sonnet-5` in full. This gateway limits each team to a list of models, though, so the alias must be added to that list, or users' tokens can't call the model from Outlook. The same applies to the corrected Opus alias.

**`claude-sonnet-5-eu` in Foundry: rejected.** The alias rule belongs to gateways. On Foundry direct, Outlook ignores any deployment whose name isn't the default, even when the `available_models` key in the manifest or bootstrap response lists it. Because a deployment's name is fixed once created, the team has to create a new deployment with the default name, `claude-sonnet-5`.